`prompts/list` and `prompts/get` are the two requests that make up the basic prompt message flow in the Model Context Protocol (MCP), specification version 2026-07-28. A prompt in MCP is a template that a server exposes to clients. The flow begins with discovery: the client sends `prompts/list`, and the server answers with the list of prompts. Usage comes next: the client sends `prompts/get`, and the server answers with the content of the prompt.

```json
{
  "jsonrpc": "2.0",
  "id": 1,
  "method": "prompts/list",
  "params": {
    "cursor": "optional-cursor-value"
  }
}
```

This example leaves out the `_meta` request metadata for brevity, but every real request MUST include the required `_meta` fields.